A cancer researcher faces two tasks. She wants to work out which cell types make up the signal across a tissue section, and she wants to place a new batch of patient-derived cells onto a model that a collaborator already trained on a larger collection. The quick decision tree in the scvi-tools skill, from Anthropic's bio-research plugin, has a branch for each.

For spatial data that needs cell type deconvolution, meaning the breakdown of spatial measurements into cell types, the tree recommends DestVI. The skill lists the data type as spatial plus an scRNA reference, and the workflow is in `references/spatial_deconvolution.md`.

For the second task, the condition is having a pre-trained reference model. Mapping a query, her new dataset, onto that reference calls for scArches, and the steps are in `references/scarches_mapping.md`.